# Is a hook the right tool? A decision guide for the Claude Agent SDK

Hooks in the Claude Agent SDK are callback functions of your own that the SDK executes when an agent event occurs, for example when a tool is called or when execution stops. They fit needs of the form "my code should step in at this point of the agent's run." Four kinds of need are covered.

| You want to | What a hook can do | Examples |
| - | - | - |
| Prevent harm | Block a dangerous operation before it executes | Destructive shell commands, unauthorized file access |
| Keep a record | Log and audit tool calls | Compliance, debugging, analytics |
| Change the data | Transform inputs and outputs | Injecting credentials, redirecting file paths |
| Involve a person | Require human approval for sensitive actions | Database writes, API calls |

Once the need is on this list, timing is the next question, because every hook is attached to an event and the event determines the moment it runs.

- Pick `PreToolUse` when your code has to act before a tool call happens. Stopping a destructive shell command belongs here, since the point is to intervene ahead of execution.
- Pick `PostToolUse` when your code should respond after a tool call succeeds. A log of completed file changes fits this event. Success is the condition for it, so it is not the event for observing calls that failed.

As an illustration, a developer who is debugging an agent and wants to see each edit that went through would attach a logging callback to `PostToolUse`. The same developer, wanting certain edits never to happen, would attach a separate callback to `PreToolUse` and have it block those calls.